**I saved only the file ID in our database. What can I do with it later?**

*We didn't keep the `FileMetadata` object from upload. Do the Claude Java SDK's file methods need that object, or is the string enough?*

The string is enough. Three Claude Files API methods act on a single file identified by its string ID:

- `client.files().retrieveMetadata(String fileId)`
- `client.files().download(String fileId)`
- `client.files().delete(String fileId)`

The fourth method, `client.files().list()`, is different: it lists files instead of targeting one ID. Your stored ID also works for messages, since `DocumentBlockParam.builder().fileSource(...)` takes a file ID, although a message that references an expired file fails. All of these calls go through `client.files()`. The Files API is out of beta, so no beta header is needed with Java SDK 2.56.0 or later.